Claude Platform on AWS supports only part of the Admin API, the interface for managing an Anthropic organization programmatically. Four endpoint groups work there: workspaces, CMEK (customer-managed encryption key) external keys, telemetry destinations, and usage and cost analytics. The platform does not offer the endpoints for members, workspace members, invites, API keys or rate-limit reports, and the legacy usage and cost reports are missing as well.